The use-case-triage skill in the ai-governance-legal plugin (anthropics/claude-for-legal) has Claude write a 1-page brief when a non-lawyer user has not had an attorney review a pending APPROVED classification of an AI use case. The user brings the brief to the attorney. It covers five things: the use case and its scope, how it maps to the team's use case registry, what policies or red lines it touches, what could go wrong in deployment, and what to ask the attorney before green-lighting.